**The `wait` tool: cases that are answered right away**

The `wait` tool (type `wait_20261101`) lets Claude wait for background calls when using async tools on the Messages API, but the application's loop does not always delay its answer. If no call is running, the loop answers the wait call right away. If the response calls `wait` alongside another tool, the loop answers every call right away. The reason for the second case is that holding the wait call, which means leaving it unanswered for a time, would delay the first result of the other tool.